**Structured outputs and their three compatible features**

Structured outputs on the Claude API, which keep responses to a schema so code can parse them, combine with three other features:

- **Streaming** hands over the structured output in pieces.
- **Token counting** counts tokens without compiling the schema.
- **Batch processing** runs structured outputs at scale with a 50 percent discount.

Each of these is listed as compatible with structured outputs.